Michael Griffiths, a Senior Director of Data Science, is quoted on Anthropic's customer support solutions page saying that "Claude fundamentally changes what's possible in automated customer care." His explanation centers on conversation quality. Being able to hold nuanced, context-aware conversations through secure enterprise channels, he said, opens up new possibilities for the way companies and their customers interact.